**Looking for a previous version of `~/.claude.json`**

Whenever Claude Code rewrites `~/.claude.json`, it copies the earlier version aside. Five of the most recent copies are retained, and so is any version that failed to parse. Don't count on them indefinitely, since the `cleanupPeriodDays` age limit removes even the final copy containing your configuration. A fresh copy of the current file remains when three conditions hold: it parses, it contains your configuration, and its size is below 8 MiB. These copies are in `~/.claude/backups/`.